A consultant is advising a maker of wound-care equipment whose new model resembles another company's product but uses a different material. The client would prefer to leave the difference unmentioned.

Under the clinical-trial-protocol skill in Anthropic's healthcare plugin, the protocol lists it. For a device on the 510(k) pathway, Claude writes part C3 of the Device Background, Predicate Device(s), at about 40 lines. The predicate is the device the new one is compared with, and the protocol gives its name, manufacturer, 510(k) number (K-number) and indications for use.

Claude then lays out the substantial equivalence rationale on three grounds: similar intended use, with an explanation of how; similar technological characteristics, meaning materials, design and energy source; and similar performance data. Differences from the predicate are stated together with a justification that they don't affect safety or effectiveness, so the new material needs that justification.